Mei runs a small market-research firm whose agents, built on the Claude Agent SDK, write reports for clients. She has been guessing what each job costs by dividing the monthly total by the number of reports, which hides the fact that some jobs run far longer than others.

Cost tracking in the Claude Agent SDK gives her a better basis. It provides token and cost accounting per session, so she can see what an individual agent session consumed in place of an average.

Tokens are the figure to watch. Anthropic token cost typically exceeds container infrastructure cost by an order of magnitude or more. A minimally provisioned container costs roughly $0.05 per hour, whereas one long agent session can spend dollars in tokens. Per-session accounting therefore shows Mei the part of her spending that is typically largest, broken down by session.